**Our hosts pull from a private registry where we mirrored the release. Which `.env` lines change for a Claude Enterprise MCP tunnel on Docker Compose, and which image is which?**

Two lines change. `PROXY_IMAGE` names the `tunnel-gateway` image (the stack's proxy), and `TUNNEL_CLIENT_IMAGE` names the `tunnel-client` image. By default they point to Anthropic's registry, pinned by digest:

```bash
PROXY_IMAGE=us-docker.pkg.dev/anthropic-public-registry/images/tunnel-gateway@<gateway-digest>
TUNNEL_CLIENT_IMAGE=us-docker.pkg.dev/anthropic-public-registry/images/tunnel-client@<client-digest>
```

Swap in the addresses of your copies. The same variables change in one other case: if you built images for a forward proxy, set the variable for each image that you built as `<repository>@<digest>`, and sign in to your registry on each host that runs the stack.